**ClickHouse Best Practices (Claude marketplace plugin)**

ClickHouse Best Practices is a plugin listed in Claude's marketplace on claude.com. Its listing summarizes it as "28 best practice rules for ClickHouse schema design, query optimization, and data ingestion — prioritized by impact." The rules therefore cover three areas of work with ClickHouse: designing schemas, optimizing queries and ingesting data. According to the listing, they are ranked by how much impact each one has.